**Finding out what an RBAC Role grants on the Claude Platform**

To learn which permissions an RBAC Role grants, a caller of the Claude Platform Organization API sends `GET /v1/organizations/rbac_roles/{rbac_role_id}/permissions`, the endpoint named List RBAC Role Permissions. Dropping the `/permissions` suffix retrieves the role itself by ID, through Get RBAC Role. Someone who wants the organization's list of roles rather than a single one uses `GET /v1/organizations/rbac_roles`, which is called List RBAC Roles.